**`versionNegotiation: { mode: "auto" }`**

`versionNegotiation` is an option of the `Client` constructor in TypeScript MCP SDK 2.0.0 or higher. With `mode` set to `"auto"`, the client probes `server/discover` on the Model Context Protocol (MCP) server and falls back to the `2025-11-25` handshake. The SDK defaults to `'legacy'`, which means `"auto"` is only active when it is written out explicitly.

```typescript
const mcp = new Client(
  { name: "mcp-client-typescript", version: "1.0.0" },
  { versionNegotiation: { mode: "auto" } },
);
```